**Briefing: how Anthropic's buying agent runs on Claude Managed Agents**

*Subject.* Anthropic's buying agent is a chat agent that answers prospective customers and takes them to checkout. Carl Johnson, a sales development leader at Anthropic, explained on September 30, 2026 why the team built it on Claude Managed Agents, which was in beta at the time.

*Components.* The agent consists of a prompt, a handful of tools and Claude. Claude Managed Agents supplies the infrastructure around them: hosting, session management, tool orchestration and the agent loop. That division left Anthropic's team to work on the three things specific to selling, namely the prompt, the tools and the knowledge base.

*Build effort.* According to Johnson, one engineer built the initial agent in just a few weeks.

*Ownership.* Engineering owned the code, while sales and content leads reviewed and edited the system prompt directly in the Console. Changes went to a staging agent first, which meant anyone could try a tweak before customers saw it.

*Versioning.* Claude Managed Agents saves every change to an agent as its own version, and Johnson credited this with making iteration less expensive. The team had reached v7 about a week into internal testing and continued to ship prompt changes weekly after launch. When needed, it could point new sessions back to a previous version.

*Future use.* At the time of writing, customers discovered the agent on Anthropic's website. Claude Managed Agents also supports scheduled runs, and Johnson described these as a path for the sales team to explore other types of customer engagement.